Neither a save nor a session start succeeds for an agent whose web tools conflict with what a self-hosted Claude Managed Agents server permits. Both requests come back with status `400`, and they keep doing so until the conflict is gone. You aren't limited to rewriting the agent, because changing the server's configuration clears the error too. The configuration to look at is the server's `web_tools` settings, and the agent is accepted once its web tools agree with them.